**Q: A skill I never added showed up in my Claude Skills list with a little team marker on it. Where did it come from, and am I stuck with it?**

Your organization's owner provisioned it. On Claude Team and Enterprise plans, owners can upload skills (which give Claude specialized knowledge and workflows) and provision them organization-wide, meaning that they are supplied to all users. A provisioned skill appears in each member's individual Skills list with a team indicator, which is the marker you noticed.

You aren't stuck with it being active. Members can toggle skills that an owner has provisioned on or off according to their own preferences.